**Q: We've just started prospecting and I'm tired of hunting for contacts in one window and copying them into another. If I hook Clarify up to Claude, can it bring in new prospects for me, or does it only handle the records we already have?**

It can bring in new ones. The Claude marketplace listing for Clarify, a CRM plugin, says that users can find and import new leads that match their ICP (ideal customer profile) directly from the conversation. Two of the plugin's tools carry names for those two steps: find-leads and import-leads. They are listed separately from the general record tools, such as get-records and create-records.